**PayPal plugin for Claude**

The PayPal plugin is a PayPal development plugin for Claude, listed in the Claude plugin marketplace on claude.com. Its listing describes its job as integrating "payments, subscriptions, invoices, disputes, and more using PayPal's APIs and MCP server." MCP stands for Model Context Protocol. The listing is at https://claude.com/marketplace/plugins/paypal and carries an "Add to Claude" button.